A bookkeeper at a three-person accounting firm spends part of each day in Claude and part of it in the firm's accounting software, and she wonders whether the client ledgers could simply be available inside Claude. Intuit Accountant Suite, a plugin listed in the Claude marketplace, is built for that. Its listing describes the purpose in one line: "Bring your client books and firm permissions into Claude."

Two things come across, then. The first is the client books, meaning the accounting records the firm keeps for the businesses it serves. The second is the firm's permissions, the rules about who may do what. She finds the plugin at claude.com/marketplace/plugins/intuit-accountant-suite. If she has no Intuit Accountant Suite account yet, the listing says she can create a free one to get started.